**How to review and reduce what Claude Duet can reach**

Claude Duet is Anthropic's agent that works across the apps you have connected to Claude. These steps show what it is doing and narrow what it holds.

1. **Open the task list.** It shows what Claude Duet has done and is doing. Each task has its own page, and you can steer the agent mid-task.

2. **Switch off an app.** Apps connected to Claude carry over to Claude Duet, and turning one off in either place turns it off in both. New access stops from that moment, and Claude's copy of the app's sign-in token is deleted.

3. **Cancel access on the service's side.** For this, remove Claude in the service's own settings for connected apps.

4. **Delete your Claude Duet data.** Disconnecting doesn't erase what the agent already learned from an app. Claude Duet keeps your conversation history and its memory, so that it can carry context between tasks, until you delete that data, which you can do anytime from the app's settings. It also uses the memory from your Claude account.

5. **Look at the page before returning the browser.** While you have control of Claude Duet's browser, Claude doesn't see the page. On handback it may be able to see what is there at that point, including anything left in a form.

Credentials are handled apart from memory. By design, Claude Duet doesn't see passwords you enter in its sign-in form, your browser cookies or your connected apps' sign-in tokens, and it can't save them to memory. They travel through separate machines that the model can't access, which is also where approvals and safety checks run. Anthropic keeps credentials separate from the agent in Claude Managed Agents the same way.